Amara runs a small web consultancy and wants one thing from Claude on her three client repositories: reviews of pull requests. After adding the repositories on claude.ai, she meets a dialog with two checkboxes already selected, and she is unsure which to keep.

The dialog is **Choose what Claude does on these repositories**, the step that finishes turning on Code Review. Amara leaves the **Code review** checkbox selected. The other checkbox, **Steward**, is for a different feature called PR Steward. If **Steward** is selected and she can change it, she should clear it unless she also wants PR Steward on these repositories.

She then clicks **Turn on**. Each repository starts set to review after every push. Completing this setup requires the Owner role or the Claude Ship Admin permission in the Claude organization.